**Does the conversion skill in Automations.app's Quora Ads Optimizer look at CAPI and deduplication too, or only the pixel? I believe it covers both.**

You have it right. The skill is `quora-ads-conversion-measurement`, included in the Quora Ads Optimizer - Automations.app plugin in the Claude marketplace. It reviews measurement through both the Quora Pixel and CAPI. Deduplication is on its review list, along with event mapping, consent and conversion attribution. Automations.app describes the skill's role as reviewing these parts of a Quora Ads measurement setup.